Lena figured that automatic detection must be the safest choice, so she turned it on for every server in the MCP Inspector. Now connecting to an old stdio server stalls, and her recorded messages include requests that a legacy client would not send.

Both symptoms explain why the Inspector's protocol era setting, `protocolEra`, defaults to `legacy` and not `auto`. In `auto`, the Inspector probes `server/discover` before falling back to `initialize`. That probe stalls against silent legacy stdio servers, and it pollutes the transcript that a developer came to read. In `legacy`, the Inspector sends a plain `initialize` with no probe.

Lena should set the old server back to `legacy` in **Server Settings**. Choosing `auto` or `modern` (the 2026-07-28 revision) is meant to be deliberate, so the Protocol tab shows what the server would see from a client behaving as she configured.